An administrator at a game studio wants one team's workspace to have its own limits for a model family. Looking at the JSON for that family, he sees two different identifiers and is unsure which one the override expects.

In the response of the Claude API endpoint `GET /v1/organizations/rate_limits`, the one he wants is the entry's top-level `id`. That value identifies the rate-limit entry, and it is what you pass as `rate_limit_id` to set a workspace's overrides for that group. The nested `group.id` is something else: the group's own identifier.

The top-level `id` is stable within the organization, so he can save it in his configuration. It differs between organizations, however. If the studio's sister company runs a separate organization, he has to list the rate limits there and take the `id` from that response.